# How to set, change or remove a spend cap in Claude for Government

A spend cap limits what one organization can spend from its billing account, the pool of credit that it is linked to. You must be a tenant administrator to set one. Organization owners can view their own caps on their organization's Billing page, but they cannot edit them.

## Steps

1. Open **Billing** in the tenant admin area. The tab is in the navigation only when credits apply to your tenant.
2. Find the billing account and go to its **Spend caps** section.
3. Click the organization's row to expand the editor.
4. Enter a dollar amount for the **5-hour cap**, the **7-day cap**, or both.
5. Click **Save caps**.

## Blank is not zero

To remove the limit on a window, leave that cap blank. Entering $0 does the opposite: the organization's requests billed to the account are refused until you raise or clear the cap.

## What happens after you save

There is no delay, because cap changes take effect immediately.

- If you raise or clear a cap, the organization's next request is admitted.
- If you lower a cap below what the organization has already used in the current window, its next request is refused, and the refusal lasts until the window resets.

Suppose an organization has used $300 in its current 7-day window. Saving a 7-day cap of $200 refuses its very next request.